**The "/format" command in the course's example MCP client**

"/format" is a command in the example Model Context Protocol (MCP) client built in the Claude Academy course "Claude with Amazon Bedrock". It corresponds to the server's "format" prompt and rewrites the contents of a document in Markdown format. The command appears when the user types a forward slash, which makes this client list the available prompts as commands. After "/format" is selected, the client asks the user to choose one of the available documents.